**Q: We install Claude Code on our SSH hosts ourselves from an internal mirror. What did the hosts need for the Claude Desktop release from early December 2026?**

Claude Desktop v18.35363.2, released 2026-12-04, bundled Claude Code 2.1.335 and changed the requirements for SSH hosts to two items:

- Claude Code 2.1.335
- SSH helper version `3754268ff2b79cd48061380c856bf0e0153061f7`, which was new in that release

Administrators who installed these on SSH hosts themselves, or served them from their own mirror as you do, had to add both before computers updated. Until both were in place, updated computers might not start or reach SSH sessions on those hosts. Many computers got 18.35363.0 first. That build had the same Claude Code and SSH helper versions, so the same pair applied to it.